**Who runs a tool when Claude's code calls it**

Even when a tool call originates in Python that Claude is running in the code execution environment, the developer's own client executes the tool. This is how programmatic tool calling (PTC), a Claude API beta enabled with `advanced-tool-use-2025-11-20`, works in the Python tutorial that the Claude Cookbook published on November 24, 2025. The response comes back with `response.stop_reason == "tool_use"`, and the client walks through `response.content`. The requests it must act on are the `BetaToolUseBlock` objects: `block.name` selects the local function from the `tool_functions` lookup, `block.input` supplies its keyword arguments, and `block.id` identifies the call.

```python
tool_name, tool_input, tool_use_id = block.name, block.input, block.id
result = tool_functions[tool_name](**tool_input)
```